**When to stop a CA cleanup and call the account team**

Halt all revocation on a Claude Enterprise MCP tunnel and contact your Anthropic account team when an old certificate authority (CA) might still be served and you never recorded its fingerprint. One trigger is an install that once connected to the tunnel but now prints nothing, or prints a value that an Owner or Primary Owner doesn't see under **Certificates**. With a record in hand, the old fingerprint is instead added to the list of CAs in use. This check belongs to "Add an old CA that is still served" (research preview: release 3.0.0 onward).